Building a recipe library server, Daniel hit a design question. One lookup always returns the full list of recipes. Another has to return a single recipe chosen by the user, and he does not want to hand-write an address for each of several hundred entries.

Model Context Protocol (MCP) servers offer two main types of resources, meaning read-only data exposed at a URI, and his two needs match them. A direct resource has a static URI with no parameters, like `docs://documents`. A templated resource includes parameters in its URI, like `docs://documents/{doc_id}`.

Daniel defines the list as a direct resource because its address never varies. The single-recipe lookup becomes one templated resource, with `{doc_id}` standing for whichever recipe the client asks for.